Ordinary classroom and school scenarios are the setting in which Claude Academy checks an educator's grasp of the 4Ds, a group of ideas taught in its pK–12 course. A learner is expected to know what every one of the 4Ds looks like in such day-to-day situations. That check is part of the closing quiz of AI Fluency for pK–12 Educators.